In the Claude Platform Compliance API, `anthropic-version` is the request header that names the API version a call uses. Leaving it out makes some endpoints, the Security posture endpoint among them, answer with HTTP 400, error type `invalid_request_error`, and this message:

```text
anthropic-version: header is required
```

Not every endpoint returns that message. The fix is to set `anthropic-version` to an available API version on every request and then resend.